**Is the SDK's automatic retry after a refusal free?**

*Total beginner. Since the SDK does the retry behind the scenes and my code makes only one call, I figured the second attempt was included.*

It isn't included. Client-side fallback is beta SDK middleware for the Messages API, and each retry it sends counts as its own request. The price follows the model that receives the retry: if you request `claude-opus-5-5` and the middleware falls back to `claude-opus-4-8`, the retry is charged at Claude Opus 4.8 rates. In some cases the refusal is billed too. One cost is handled for you: the middleware redeems fallback credit, so a cached conversation isn't billed as a second cache write. Server-side fallback needs one request instead of two, so use it where it's available.